# Questions and answers: a slow, expensive Claude Opus 5.5 agent

**Should I bring in a second model to fix this?**
Not first. Sweep effort on the model you already run, since most workloads end there. If the sweep reveals a gap, the next thing to price is the stronger model by itself at low effort. A second model comes after both.

**What does time pressure save?**
Time pressure here means telling the agent that time matters and showing it the elapsed time on every request. Anthropic tested both changes on a single Claude Opus 5.5 agent at `medium` effort. The typical (median) DRACO research task took 47% less time and cost 60% less, and the average score was 4.1 points lower.

**Will every workload see savings that large?**
Other benchmarks showed much less. On HLE the typical task finished in 14% less time. On an internal physics set it finished in 7% less, and the physics score was 3.0 points lower.

**Is dropping to `low` effort better than adding the clock?**
It is a steeper trade. In the same measurements, `low` effort cut more time and more cost than the two changes did, and it also gave up more score.

**What if I would rather spend money than prompt the agent to hurry?**
Use fast mode by setting `speed: "fast"`, which applies to Claude Opus 5.5 and Claude Fable 5.2. Output tokens per second rise by up to 2.5x, and tokens cost twice their standard prices.

**Can I turn fast mode on halfway through a conversation?**
Switching speed mid-conversation misses the prompt cache, so choose the speed before the conversation begins if you depend on cached context.